When an admin turns organization discoverability on or off, the Claude Compliance API logs `org_discoverability_enabled` or `org_discoverability_disabled`, and an admin's edit to the discoverability settings is logged as `org_discoverability_settings_updated`. Domain changes appear in the same activity feed. The start of domain verification is `org_domain_add_initiated`, a domain becoming verified is `org_domain_verified`, and taking a domain off the organization is `org_domain_removed`.